**`dispatch_analysts`: defining the custom tool (TODO(workshop-4))**

`dispatch_analysts` is the custom tool held by the head of research, the agent that users chat with in the research-desk workshop from Anthropic's cwc-workshops repository. Participants define it in TODO(workshop-4), a stub in `src/lib/provision.ts`. The definition has three parts: a name, a description that tells the head *when* to use the tool, and a JSON schema with `tickers` and an optional `focus`. It contains no implementation. The app's server takes on that role later, in Act 5 of the workshop.